**Anthropic-held client credentials** (`oauth_anthropic_creds`) let Claude sign users in to a remote MCP server with an OAuth client that the developer creates. For a Claude connector directory listing, the client goes in the developer portal's **How users authenticate** section at submission:

1. Set **Authentication requirement** to **Always required** or **Required when the server asks**.
2. Under **Authentication methods**, locate the **OAuth sign-in** card, or click **Add OAuth sign-in** if there is none.
3. Under **OAuth client**, select **Anthropic-held client credentials** and fill in **Client ID**.
4. Under **Client secret**, select **Anthropic holds a client secret** and enter the secret.